**Claude Code's prompt before writing shell startup files**

The shell startup files `.zshenv`, `.zlogin` and `.bash_login`, along with the `~/.config/git/` directory, gained a safeguard in Claude Code 2.1.160 on June 2, 2026. That release added a prompt before writes to these locations. The reason given was that such writes could otherwise lead to unintended command execution.